A disaster-recovery drill is coming up at a regional theater's box office. The runbook for its self-hosted Claude Managed Agents server has two steps: restore the backup, start the server. Since that backup was taken, staff archived the ticket-reminder agent for a show that closed and paused a donor-newsletter agent.

Run as written, the drill could bring both back. They are scheduled deployments, agents that start at set times, and a restore undoes any pauses and archives made after the backup. The restored schedules can then begin starting sessions again, and patrons might get reminders for a production that has ended.

The runbook needs a step in the middle:

1. Restore the backup.
2. Pause the restored schedules.
3. Start a server.

The pause has to come before any server starts.